**Will I be double-billed for Claude Max after upgrading to Team?**

I'm mid-cycle on Max. Should I cancel it by hand before moving to the Claude Team plan so I don't pay twice?

With an in-place upgrade, where your existing organization becomes the Team organization, there's no need. Your individual Pro or Max subscription is cancelled automatically, and you receive a prorated refund covering the unused part of the billing period. That refund usually shows up immediately, but it can take a few days after the Team payment clears. This applies only to in-place upgrades. If you check "Keep your personal account separate", your individual subscription stays active, and Apple App Store subscriptions default to a separate Team organization.